One hand-typed prompt came back looking good, and the developer of a catering quote generator is ready to send every customer through the new settings. The change moves Claude Opus 4.6 from extended thinking, with its fixed `budget_tokens`, to adaptive thinking, where `output_config.effort` sets the depth.

A single prompt is too little. Before traffic moves, a sample of real requests should go through the Claude API with the new settings. Three things get compared with the earlier results: answer quality, latency, and thinking token usage, which is reported in `usage.output_tokens_details.thinking_tokens`.

The `stop_reason` on each sample response deserves a look as well. A value of `max_tokens` means the response ran into the limit, and `max_tokens` has to hold the thinking plus the answer. There are two fixes: raise `max_tokens`, or choose a lower effort level.